Four consecutive lessons in Claude Academy's course "Deploying Claude Enterprise with confidence" deal with organizations, groups, surfaces and connectors. A learner looking for "One organization or many" or "Your groups" finds them under the part called Structure & Identity. For "Surfaces each group gets" and "Connectors", the place to look is the next part, which is called Access.